**Everyone says the 1M context error tells you to run `/usage-credits`, but mine in the Claude Desktop app doesn't mention any command. Where do I go?**

The wording you're seeing is expected. `Usage credits required for 1M context` means your request needs the 1M-token extended context window and your plan includes it only through usage credits. In a Claude Code session that the Claude Desktop app runs, the hint attached to that error names no commands.

Instead, the hint points you to the claude.ai usage settings page. On Team and Enterprise plans it says to turn on usage credits at claude.ai/admin-settings/usage or to ask your admin.